A model upgrade ticket lands on the desk of a developer at a logistics-quote generator: move everything to Claude Opus 5.6. The company runs on Claude Platform on AWS and had Zero Data Retention (ZDR) enabled long ago, so the developer expects the new model to inherit that arrangement.

It might not. Claude Opus 5.6 is one of the Covered Models, and these require 30-day data retention unless the organization qualifies to use them under ZDR. Having ZDR does not settle the question, so the first step is to ask the Anthropic account representative whether the company qualifies.

If the answer is no, two routes remain. Any workload that needs ZDR can stay on a model that has no such retention requirement, or the company can look at the other ways Anthropic offers to use a Covered Model.